The Programs page of the Claude Console (platform.claude.com/settings/programs) shows whether an organization has access to Enterprise Frontier Safeguards (EFS). With the organization that carries customer traffic selected, a **Configure** button on **Enterprise Frontier Safeguards** signals access. A missing button calls for reloading the page after a few minutes. One case needs an extra check: if the organization has or once had EFS only for its own use, the Anthropic account team must confirm that it can offer EFS to customers. A company without an account team contacts the Anthropic sales team.